**Remote Control and agent teammate permission prompts**

Remote Control in Claude Code gained a new ability in version 2.1.336, released December 3, 2026: answering the permission prompt of an in-process agent teammate. The addition was described specifically for in-process teammates. To confirm that an installation is at or past that version, check it from the shell:

```
claude --version
```